**Can an MCP client force a task to stop?**

No. A Model Context Protocol (MCP) server may keep working on an asynchronous task after a client asks to cancel it, and the task may never reach the `cancelled` status. What the server owes the client is an acknowledgement of the `tasks/cancel` request and nothing more. Whether the work actually halts, and at what moment, is the server's choice. SEP-2663, the Tasks Extension proposal created 2026-04-27, calls this arrangement cooperative cancellation.